Agents in the Claude for Financial Advisors plugin are Markdown files stored at `agents/<name>.md`. The plugin's CONTRIBUTING.md sets two requirements for each of them. An agent has a single, narrow job, and it states which connectors it reads from. Connectors are the links to third-party systems that the plugin declares in `.mcp.json`.